Printing the instruction that opened a Claude Managed Agents (beta) session takes two nested loops in Python, one over events and one over each event's content blocks. Assume `seeded_session` was created with this entry in `initial_events`, its list of creation-time events: `{"type": "user.message", "content": [{"type": "text", "text": "List the files in the working directory."}]}`.

```python
for event in client.beta.sessions.events.list(seeded_session.id):
    if event.type == "user.message":
        for block in event.content:
            if block.type == "text":
                print(f"Seeded event: {block.text}")
```

The outer filter keeps `user.message` events, and the inner one keeps `text` blocks. Most standard session samples need changes on Amazon Bedrock.